A developer at a meal-kit company wants to move Claude off a seasonal promotions Slack channel in a single pull request. The change sets `deletion_protection = false` and also swaps the IDs in the `slack` argument. The plan fails even though the file plainly says protection is off.

For Claude Tag's channel resource, `anthropic_beta_claude_tag_slack_channel` (beta, Claude Enterprise organizations only), the Terraform provider reads `deletion_protection` from state, not from the configuration. State still holds `true` until an apply has recorded the new value. As a result, one apply can't both turn protection off and remove the channel.

Split the work. First apply only the preparation:

```hcl
deletion_protection = false
```

If Claude is on in the channel, include `enabled = false` in its settings, because the API can otherwise refuse removal with `slack_channel_enabled`. Make the destructive change in a later apply.